# What a Claude Desktop on 3P export file holds

Claude Desktop on third-party (3P) keeps conversations and settings on the device, and an export packs a user's data into one zip file. Two settings under `claudeAiImport` control this. `enabled` allows imports. `exportEnabled` lets users save an export anywhere they can save files, and it works only while `enabled` is on.

An export contains:

* Sessions, with attached and output files
* Projects and their files
* Memory, scheduled tasks, saved skills, uploaded plugins, and some app preferences
* Designs and slide decks
* The commands, arguments, and environment variable names of local MCP servers
* The paths of other folders that projects use, and of folders and files that scheduled tasks use

Setting `allowedOrganizationUuids` narrows the file to sessions, their files, and project names and instructions.

Project files come from each project's folder directly inside **Projects** in the user's Claude files folder, which is `~/Claude/Projects` by default. When a project has several folders there, only the first is included. Files added under **Files** go in too, as do the folders there that **Merge into existing** added. Claude Desktop 20.24353.0 or later also covers project folders in a `Claude/Projects` folder that the app created inside an allowed folder.

The app version limits the contents. Before 4.23118.0, an export holds only sessions, their output files, and project names. A setting that is already on extends to the other data when the user's app updates to 4.23118.0 or later, and to designs and slide decks at 18.19841.0 or later. Turning off `enabled` or `exportEnabled` stops imports or exports respectively.

The zip file isn't encrypted, so a password or API key written in the exported content is copied as it is.